**Annotated commands: the "stop the old install" step of an MCP tunnel replacement**

Replacing a Claude Enterprise MCP tunnel that shows "This is a beta tunnel" takes seven steps, and stopping the old install is the fifth. Four come before it: setting up the new tunnel, adding its connectors, moving members over, and removing the old connectors. Archiving the old tunnel and deleting its credentials come after.

For a Helm install with the default name `mcp-tunnel`, the step looks like this:

```bash
kubectl -n mcp-tunnel scale deployment/mcp-tunnel --replicas=0
kubectl -n mcp-tunnel wait --for=delete pod --timeout=330s \
  -l app.kubernetes.io/instance=mcp-tunnel,app.kubernetes.io/component=gateway &&
  helm uninstall mcp-tunnel -n mcp-tunnel
```

- `--replicas=0` scales the old deployment down.
- `wait --for=delete` gives the gateway pods up to 330 seconds to disappear.
- `&&` runs `helm uninstall` only when the wait succeeds. After a timeout, run `kubectl -n mcp-tunnel get pods` and look for a stuck pod before repeating the commands.

Other tools change the beginning or the ending. With `kubectl apply`, drop the `&&` and the `helm uninstall` line, and once the pods have gone, delete the resources listed in this install's manifests from the cluster. With Argo CD, switch off automated sync before the scale command, drop the same two pieces, and finish by deleting the install's Application.

Docker Compose needs no `kubectl` commands. Run `docker compose down` from the old install's directory, and afterward remove the renewal job from the host's schedule.

Whichever tool applies, repeat the step for every old install under its own name, never `mcp-tunnel-3`, which belongs to the replacement.